**Sandbox provisioning: when it happens and what shapes it**

Sandbox provisioning is the first thing Claude Managed Agents (beta) does when a session receives a user event. The build follows the configuration of the environment that the session references. In the Python SDK, a session names its environment through `environment_id`, where `agent` and `environment` are objects created earlier:

```python
session = client.beta.sessions.create(
    agent=agent.id,
    environment_id=environment.id,
    title="Quickstart session",
)
```

When a user event is later sent to this session, the sandbox is provisioned from the settings of that environment.